Between classes, a seventh-grade teacher has about a minute to decide whether the proportions check Claude just built will do. An open invitation to request edits would leave her to think up options herself. Step 7 (Close) of Anthropic's `k12-check-for-understanding` skill handles this moment differently.

Claude is told to ask whether the check is what the teacher needs and to offer at most two specific changes drawn from that particular check. The skill's examples are a different rigor level, a second item on the same component (the single idea within the standard that the check targets), or a constructed-response version. It rules out "let me know if you want changes." If she picks one of the offers, Claude makes the change, rewrites both the student file and the teacher guide, and asks again.